Before any code is written, a product lead at a fashion company needs to work out how an automated helper should think through an outfit the way a human stylist does. J.Crew's product team faced this planning question for Style Advisor, the AI stylist it launched on JCrew.com on November 12, 2026. The team used Claude Fable 5.1 to plan how Style Advisor should reason like a stylist. Claude Fable 5.1 is Anthropic's model for complex, open-ended work. In J.Crew's process this planning step came first, and building a working prototype followed it. The product lead's takeaway is the order and the tool: planning the reasoning with Claude Fable 5.1, then prototyping.